**Broker redirect URIs for the local Microsoft 365 connector**

The Entra app for the local Microsoft 365 connector in Claude Desktop on 3P needs a broker redirect URI for each operating system deployed to, when managed devices use brokered sign-in through the OS identity broker. These come in addition to `http://localhost` for browser sign-in. On the **Mobile and desktop applications** section under **Authentication**, select **Edit** (on older portals, the **Add URI** row), add the URI, and select **Save** at the top. Entra may afterwards list the `msauth` URI under **iOS / macOS**, which is expected.